The code behind a wine-club app's tasting notes is short: it hands a prompt to an orchestration framework, which calls Claude Sonnet 4.6. Because the developer never wrote any randomness settings, he reports that the notes will certainly keep Anthropic's mark on AI-generated text.

His own code is only part of the picture. A framework or client library might set the sampling parameters `temperature`, `top_p`, or `top_k` on the developer's behalf. On Claude Opus 4.6, Claude Sonnet 4.6, Claude Opus 4.5, Claude Sonnet 4.5, Claude Haiku 4.5, and Claude Opus 3, a request carrying a non-default value for any of the three might produce output without Anthropic's text watermark.

Leaving the parameters out of application code may therefore fall short. Before repeating his claim, the developer should look at the framework's settings and the request body it sends, and remove any of the three it sets.